To make promptfoo use a different Python binary than the `python` it runs in the shell by default, a developer supplies either an executable name found in the PATH (for example `python3.11`) or a path (for example `/path/to/python3.11`). The evaluation README for Anthropic's Text-to-SQL with Claude cookbook in claude-cookbooks names the environment variable that takes this value: `PROMPTFOO_PYTHON`.

```
export PROMPTFOO_PYTHON=python3.11
```